A QA lead at an online retailer has signed off on a list of behaviours the new search page must show, and he wants browser tests written for them. His team already uses Cypress, and he has no wish to see a second framework appear in the codebase.

The skill for this in the Kane CLI Agent Tests plugin, from the Claude marketplace, is `kane-write-e2e`. It is meant for use only when the user asks to add, write or generate end-to-end, UI or browser tests for approved acceptance criteria, so his signed-off list is the needed starting point. The skill writes tests in whatever the repository already uses, with idiomatic Playwright and Cypress named among the options. For his repository that means Cypress tests that sit alongside the existing ones.